**The Fastly Agent Toolkit: scope and structure**

Fastly, the company behind the Fastly edge cloud platform, makes a plugin called the Fastly Agent Toolkit, which is listed in the Claude plugin marketplace. Its one-line description reads "Fastly development tools and platform skills". The plugin is a collection of six specialized skills, and their shared purpose is to give a coding agent deep knowledge of Fastly's platform.

Fastly's listing says the toolkit spans the full Fastly development lifecycle. That lifecycle runs from writing and linting VCL code, through running Compute applications locally, to managing services, caching, security and deployment by way of the Fastly CLI and API.

The six skills divide that ground by subject. One holds Fastly platform knowledge, which takes in services, caching, WAF, TLS, DDoS, purging and API usage. A second deals with Fastly CLI operations. The remaining four are each named for a development tool: Falco, Viceroy, Fastlike and XVCL.

In this toolkit, a skill supplies curated reference documentation, and the agent consults that documentation while it works on a Fastly project. Fastly states that the material helps the agent avoid common pitfalls, and it names four of them: VCL scope violations, incorrect Vary header placement, missing `local_server` configuration and deprecated syntax.